`Configs` is the per-tool settings list on `anthropic.BetaManagedAgentsAgentToolset20260401Params`, the Go SDK's beta type for the built-in agent toolset in Claude Managed Agents. Its elements are `anthropic.BetaManagedAgentsAgentToolConfigParamsUnion` values, each naming one tool through a variant such as `OfWebFetch` or `OfWebSearch`. Setting `Enabled: anthropic.Bool(false)` on an element disables that tool. These two entries switch off web fetch and web search:

```go
Configs: []anthropic.BetaManagedAgentsAgentToolConfigParamsUnion{
    {OfWebFetch: &anthropic.BetaManagedAgentsWebFetchToolConfigParams{Enabled: anthropic.Bool(false)}},
    {OfWebSearch: &anthropic.BetaManagedAgentsWebSearchToolConfigParams{Enabled: anthropic.Bool(false)}},
},
```